An irrigation-planning agent for a farm cooperative keeps field notes as files on the cooperative's server. A developer planned a cron job to push changed notes upstream and pull in corrections made elsewhere.

That job already exists inside Claude Managed Agents. In a self-hosted environment, the SDK's `EnvironmentWorker` reconciles attached memory stores after tool calls, at most once per sync interval. Each reconciliation works in both directions: remote changes are written to disk, and files the agent changed are uploaded to Anthropic. The default interval is 15 s and the minimum is 5 s. In Python:

```python
worker = EnvironmentWorker(client, workdir="/workspace", memory_sync_interval=5)
```

A shorter interval narrows the stale window but makes more memory-store requests, and `None` disables memory support entirely. Only the Python, TypeScript and Go SDK workers sync stores, and not on Claude Platform on AWS or Claude Models on Google Cloud (Anthropic managed).